Jonas gives his furniture-store agent a long product handbook as instructions, followed by two lines about the current shopper. The handbook never changes, and he wants it cached while the shopper lines vary.

In the TypeScript Agent SDK, `systemPrompt` accepts an array of strings. Placing the exported constant `SYSTEM_PROMPT_DYNAMIC_BOUNDARY` between the static and per-request parts caches the static part of a custom prompt.

```typescript
import { query, SYSTEM_PROMPT_DYNAMIC_BOUNDARY } from "@anthropic-ai/claude-agent-sdk";

query({
  prompt,
  options: {
    systemPrompt: [handbook, SYSTEM_PROMPT_DYNAMIC_BOUNDARY, shopperNotes],
  },
});
```

His build agents, which run on many machines, use Claude Code's own system prompt through the preset form. For those, `excludeDynamicSections: true` moves per-session context into the first user message, giving better prompt-cache reuse across machines:

```typescript
systemPrompt: { type: "preset", preset: "claude_code", excludeDynamicSections: true }
```